A gateway that forwards traffic from many customers to Claude has to mark each Messages request with the customer it belongs to, since an untagged request is attributed to nobody. The mark is the customer's user profile ID, a `uprof_` value obtained by registering the customer once. In the Python SDK for the Claude API, that value travels as one more keyword on `client.messages.create`, named `user_profile_id`. Below, `profile` holds the customer's user profile object.

```python
message = client.messages.create(
    model="claude-opus-5-6",
    max_tokens=16000,
    messages=[{"role": "user", "content": "Hello"}],
    user_profile_id=profile.id,
)
```